`char_location` is the citation type that the Claude API returns for plain text documents. It carries five fields besides `type`: `cited_text`, `document_index`, `document_title`, `start_char_index`, and `end_char_index`. The start index is 0-indexed, and the end index is exclusive, meaning the character at that position falls outside the cited range. An example citation:

```json
{
  "type": "char_location",
  "cited_text": "The exact text being cited",
  "document_index": 0,
  "document_title": "Document Title",
  "start_char_index": 0,
  "end_char_index": 50
}
```